Kenneth Turner directs a regional travel agency and is preparing next quarter's plan for its website. He needs three larger deliverables: a graded report on the site's search health, a complete plan for what to publish, and a view of openings in the market.

Alongside its 11 skills, the SearchFit SEO plugin for Claude Code includes 3 autonomous agents, and each matches one of his needs. The SEO Auditor produces scored audit reports, which covers the graded report. The Content Strategist builds full content plans. The Competitor Analyzer identifies market opportunities. Kenneth's three deliverables therefore come from one free plugin, listed in the Claude plugin marketplace.